**Stopping Claude Tag from sending a credential**

About a minute is the window within which Claude Tag ceases to send a credential once it has been removed from a Bundle. The removal is permanent and also ends the access to hosts that came with the credential. At the service the secret belongs to, the secret is left unrevoked. In the beta organization API, the request that does this is Delete Bundle Credential:

```
DELETE /v1/organizations/claude_tag/bundles/{bundle_id}/credentials/{credential_id}
```